**`thread: false`, `thread=False` and `DisableThread`**

These settings turn off a default of the Claude SDK's beta tool runner, which otherwise uses a message thread (beta header `message-threads-2026-08-12`) to keep the conversation on the server. You set them when you create the runner.

| SDK | Runner without a thread |
| --- | --- |
| Python | `tool_runner(..., thread=False)` |
| TypeScript | `toolRunner({ ..., thread: false })` |
| C# | `ToolRunner(parameters, tools, thread: false)` |
| Go | `BetaToolRunnerParams{DisableThread: true}` |
| Java | `ToolRunnerCreateParams.builder().thread(false)` |
| PHP | `toolRunner(..., thread: false)` |
| Ruby | `tool_runner(..., thread: false)` |